**New to all this, sorry if it's basic! I read that the older Usage and Cost API is "still supported," so I assume it's fine for our Claude Platform on AWS setup?**

For Claude Platform on AWS, use the Usage and Cost Analytics API instead. It reports both usage and cost, and it has more grouping and filtering dimensions than the older API. Be aware that it is in beta.

The API you read about, the Usage and Cost API, is the legacy pair of endpoints `/v1/organizations/usage_report/messages` and `/v1/organizations/cost_report`. It is supported for Claude Console organizations, but Claude Platform on AWS has its own instruction, which points to the newer API. New integrations in general are also directed to the Usage and Cost Analytics API.